Programmatic tool calling gives a different meaning to a Claude API response that holds an unresolved `server_tool_use` block and a client `tool_use` block. The client call originates in code running in the `code_execution` tool, and its `caller` field names the `code_execution` block responsible. That code has already begun and is paused until `tool_result` blocks arrive. Sending them resumes the execution and does not start a deferred tool.